The raw chain of thought never came back from Claude Fable 5 or Claude Mythos 5, which launched on June 9, 2026; a readable summary was what a caller could get. Even the summary was left out unless requested, as on Claude Opus 4.8, Claude Opus 4.7, and Claude Mythos Preview, where the default is also `"omitted"`. The field that governs this is `thinking.display`, and the value that brings summaries is:

```
display: "summarized"
```